**Briefing: general availability of the Claude Platform on AWS**

Anthropic announced on May 11, 2026 that the Claude Platform on AWS was generally available. The offering gives AWS customers a new way to reach the full set of Claude Platform features while using AWS for authentication, billing and commitment retirement, meaning that the charges retire against commitments the customer already holds.

**Feature coverage.** According to Anthropic, this was the first time the full set of Claude API features had been brought to AWS customers. New features and betas ship on the Claude Platform on AWS on the same day they go live on the native Claude API.

**What customers could build at launch.** Starting on the announcement date, customers could deploy agents at scale with Claude Managed Agents. They could also build with tools including code execution, skills and the advisor strategy.

**Models.** Three models were available at general availability:

- Claude Opus 4.7
- Claude Sonnet 4.6
- Claude Haiku 4.5

Anthropic said that new models would ship on the Claude Platform on AWS as they launch.

**Geography.** In the same announcement, Anthropic said the Claude Platform on AWS would be available in most AWS commercial regions and would support two inference geographies, global and U.S.